Quillit, Civicom's product for qualitative market researchers, selected Claude after extensive evaluation, according to Anthropic's case study. One reason was Anthropic's emphasis on data ethics and governance, which aligned with the strict content analysis requirements of Quillit's clients. Another was capability: Claude's benchmark performance on multi-task learning and its reasoning capabilities proved superior for Quillit's use cases, the case study says.